Halfway through a long smart-home troubleshooting chat on Claude Opus 5.5, the automatic recap comes back blank. The request defines `tools` for reading device status, and the logs show a `compaction` block with `content: null`.

This is a known limitation of threshold compaction, the beta Messages API feature (header `compact-2026-01-12`) that summarizes older context at a token trigger. When a request includes `tools`, the requested model, here Claude Opus 5.5, occasionally calls a tool during the internal summarization step instead of writing the summary. This Python check spots the case:

```python
compaction_block = next(
    (block for block in response.content if block.type == "compaction"), None
)
no_summary = compaction_block is not None and compaction_block.content is None
```

To prevent it, set `instructions` to a summary prompt that explicitly tells the model not to call tools. One exception applies: a message thread does not accept `instructions`.